**Decision guide: directory mode or .docx-direct mode for `comment.py`**

The docx skill in Anthropic's anthropics/skills repository gives Claude a helper, `scripts/comment.py`, for adding comments to Word files, since the skill states that comments take six cross-linked files. The helper can be pointed at two kinds of input, and one question settles which to use: will `document.xml`, the XML file holding the document's body, also be edited?

**If yes, use directory mode.** Here the script runs against a directory into which the `.docx` has already been unpacked. The skill prefers this mode whenever Claude is also editing `document.xml`, for example to place comment markers, because it saves an unzip/rezip cycle. The first argument is the directory and the second is the comment text:

```bash
python scripts/comment.py unpacked/ "Fees & expenses cap is too low"
python scripts/comment.py unpacked/ "Agreed" --parent 0
```

In the second line, `--parent` takes the ID of a parent comment, which is `0` in this example.

**If no, use `.docx`-direct mode.** The script accepts the Word file itself, and `-o` names the output file:

```bash
python scripts/comment.py contract.docx "This cap is too low" -o annotated.docx
```

| | Directory mode | `.docx`-direct mode |
|---|---|---|
| Input | an already-unpacked directory such as `unpacked/` | a file such as `contract.docx` |
| When the skill calls for it | `document.xml` will be edited too | all other cases |
| Option shown in the example | `--parent 0` | `-o annotated.docx` |